A browser extension at a grocery retailer sends each claude.ai prompt to the company's AI security server for a check. It cannot see prompts typed into Claude Code in a terminal, and the developer who maintains it wants one mechanism for everything.

Inference hooks, released in beta for Claude Enterprise organizations on August 5, 2026, moved that check to Claude's side. The organization points Claude at its AI security server. Each governed prompt across claude.ai, Cowork and Claude Code is then held until the server returns an allow or deny verdict, and only afterwards can inference proceed.

The requests sent to the server are signed, and the organization can configure how failures are handled. Every denial is recorded in the compliance Activity Feed.